To log the reasoning spent on each call, an application using adaptive thinking on the Claude API needs one number from every response. Since Claude decides request by request whether and how long to think, that number varies. Take this usage data:

```json
{"usage": {"output_tokens": 505, "output_tokens_details": {"thinking_tokens": 163}}}
```

The value to record is 163, not 505. Its full path is `usage.output_tokens_details.thinking_tokens`.